**Q: Experienced backend dev here. How does the widget get from my hosted MCP server into the chat in the usual setup?**

The most common shape, per Anthropic's `build-mcp-app` skill, is the remote MCP app: a hosted streamable-HTTP server that serves widget templates as resources. Tool results reference those templates.

The flow starts when the Claude host sends `tools/call` to your server and gets back the result plus a widget reference. The host then fetches the template with `resources/read`, receiving the widget's HTML/JS. It renders that template in an iframe sandbox and brokers the messages between the widget and Claude.